`listing-texts` is the skill in the Omnicasa plugin for Claude that handles property ad texts and descriptions. It can write them, rewrite them or translate them, and it works in Dutch, French and English. The texts are drawn from the property's own data in Omnicasa, a real estate CRM, and the skill saves them after approval.